**Do my repo copies move to our organization's server?**

*What decides whether a Cowork project's GitHub files go to our server or stay on my laptop?*

This concerns organizations that deploy Claude Desktop with their own model provider and have set up the GitHub connector. If your work is imported to the organization's server, the copies that nobody has changed go there as ordinary files. Without an import they remain on your computer, and Claude Desktop doesn't tell you so.

A repository's copies also stay on your computer in three cases:

- Not all of them fit.
- You've shared the project there.
- Claude Desktop signs in to the server with a shared key and not as you.

In those three cases, Claude Desktop names the repository.